A platform engineer running dozens of agents on a freshly ported codebase wants to know who triggers the next compile and when the whole loop ends. Anthropic's Claude Code Migration Kit settles both questions in its survey build prompt, `05-survey-build.md`, used at Step 4.

The survey build is one scripted build over everything, and its errors form the queue that fixers work through. The daemon that owns the build, a background process, is the only process that reruns the survey build. It does so once per round, and the purpose of each rerun is to produce the next queue. The fixers themselves have no compiler access. The stopping rule is short: "Repeat to zero." In her migration, each round starts from the errors of the latest build, and rounds continue until no errors remain.